A role in the system prompt tells Claude what kind of assistant it is for a given application. Setting one focuses Claude's behavior and tone for the use case, and even a single sentence makes a difference. One such sentence is:

```text
You are a helpful coding assistant specializing in Python.
```

Giving Claude a role is a general prompting technique for current Claude models, including Claude 4.6 and later models and Claude Haiku 4.5.